Once a Claude model has written part of an answer, declining the rest does not cancel the charge. The developer pays for the request's input and for whatever output was generated before the model stopped, at that model's usual prices and on any platform. Category-based exemptions cover only declines that come before any output, so they do not help here. Claude Platform's refusals and fallback pricing describes this case as a refusal partway through the response, and it is billed in any refusal category.